**Office hours: "Same header on two clouds, so why does only one fail?"**

*A developer writes:* "My note-taking product calls Claude through Claude Models on Google Cloud (Google managed) and through Claude in Microsoft Foundry. I send the end customer's user profile ID the same way to both, and Foundry answers with a `400`."

```
anthropic-user-profile-id: uprof_011CZkZCu8hGbp5mYRQgUmz9
```

*The reply:* The placement is correct for both. The Google managed offering takes the ID in that header and not in the request body, for profiles created in an organization on the Claude API or, as an alternative, on Claude Platform on AWS. Foundry uses the same header, but only once a link exists.

Two things need checking on the Foundry side.

First, find out how the deployment is hosted. The steps described here cover deployments hosted on Anthropic. For one hosted on Azure, stop sending user profile IDs and contact your Anthropic account team before going further.

Second, for a deployment hosted on Anthropic, ask whether the organization holding your Foundry resource has been linked. Until it is, a request with the ID of a profile from your Claude API organization gets a `400`, which matches what you see. Profiles for Foundry must be created in a Claude API organization, so the Claude Platform on AWS alternative from the Google side isn't among Foundry's options.

Be careful about reading much into the Google side's successes, too. On the Google managed platform, a successful response doesn't confirm that the ID matches one of your user profiles.